Claude Duet sessions come back from the Compliance API remote session endpoints, in beta and for Claude Enterprise organizations only, with `product_surface` equal to `claude_duet`. Their transcripts are partial. Omitted content includes Claude's side of voice calls; memory, internal tools, and the inputs and results of many other tools; banners with helpline or election information; and, for a session moved over from another product, Claude's earlier turns. That list is not exhaustive.